**How to Start Using the Find Your Great Connector with Claude**

1. **Meet the prerequisites.** You need a Find Your Great account with at least one connected work integration. The connector's tools read the activity those integrations capture, so an account alone is not enough.

2. **Choose scopes on the consent screen.** A scope is a category of data that Claude can read, and you decide which ones to grant. The six on offer are Work Activity, Career Signals, Patterns, Plans & Goals, Impact Updates and Team.

3. **Check what a scope contains before granting it.** Work Activity, for example, covers activities, projects, decisions and meetings, and it includes message content and meeting transcripts.

4. **Ask about your work.** The connector's listing on the Claude marketplace suggests prompts such as these:
   - "What did I work on this week?"
   - "Where did my time actually go last quarter?"
   - "What decisions did I make on the authentication project, and why?"
   - "How are my evaluation scores trending?"
   - "Draft an impact update for my manager covering the last two weeks."

5. **Revoke access when you want to.** Access can be withdrawn at any time from Settings → Connections.

One boundary applies throughout. The listing states that every tool is scoped to the account that authorized the connection, so the connector can never read another member's data.